**Access tokens from our MCP provider are short-lived. Who renews them once they're in a vault, me or Anthropic?**

For credentials of type `mcp_oauth`, the renewal is automatic. Claude Managed Agents refreshes those tokens using the standard OAuth 2.0 `refresh_token` grant, the flow in which a refresh token is exchanged for a new access token. The vault, which is the store of credentials that Anthropic manages on your behalf, keys the credential by `mcp_server_url` and the token is injected when the agent connects to that server. Of the two MCP credential types, `mcp_oauth` and `static_bearer`, choose `mcp_oauth` for tokens that need this refresh. The `access_token`, `refresh_token` and `client_secret` values that you supply are write-only and never come back in API responses.